**File watcher fired mid-session. Which role do I use to tell Claude?**

Use `system`. Something your application observed is an operator-level fact, and the Claude Messages API lets you deliver it as a mid-conversation system message, meaning a `role: "system"` entry appended to `messages`, on supported models such as `claude-opus-5-6`:

```json
{"role": "system", "content": "utils.py was modified on disk since you last read it."}
```

Other detected state changes fit the same pattern: the user toggled an auto-approve setting, the set of available tools changed, or the remaining token budget dropped below a threshold. Sent as a `user` message, the notice would be treated as coming from the end user. Appending it also leaves the cached prefix intact, unlike an edit to the top-level `system` field.